A week after a grant-writing platform adopted Claude Opus 5.6, three complaints arrived. The funder search cost more per run, one detailed proposal review felt thin, and the in-house coding agent began using tools without explaining itself.

All three match known working-style differences from Claude Opus 5.5, and a prompt adjusts each one:

- **Research:** With search or document tools, Claude Opus 5.6 might read more, sometimes more than the task needs. If that raises costs, ask it to keep research focused.
- **Writing:** Claude Opus 5.6 writes more concisely and in rare cases is too terse for detailed work such as legal review. Ask for full detail.
- **Plans:** In agentic coding, Claude Opus 5.6 might call tools before stating its plan. Ask for progress updates.

The developer should apply these prompts in new conversations, which avoids editing earlier turns, something that returns a 400 error by default on Claude Opus 5.6.